PHP and Go developers who want Claude to request shell commands through the Claude API each have a typed way to offer the bash tool (`bash_20250124`), which their own application then executes. A PHP request lists an instance of the tool class:

```php
tools: [new \Anthropic\Messages\ToolBash20250124()]
```

A Go request wraps a parameter struct in the tool union type:

```go
anthropic.ToolUnionParam{OfBashTool20250124: &anthropic.ToolBash20250124Param{}}
```

The names to remember are `ToolBash20250124` in PHP and `ToolBash20250124Param`, set on `OfBashTool20250124`, in Go.